Moving Java code for Claude Message Batches (asynchronously processed sets of Messages API requests) from the standard path to the beta path means changing imports as well as the call. The Claude Java SDK gives the batch params classes identical names in both packages, so the simple class name does not show which one a file uses. Code that calls `client.messages().batches()` imports `com.anthropic.models.messages.batches.BatchCreateParams`. After switching to `client.beta().messages().batches()`, the import line becomes:

```java
import com.anthropic.models.beta.messages.batches.BatchCreateParams;
```